**I have about 600,000 words of text. Will it fit in Claude Opus 5's 1M-token context window?**

Probably not. Claude Opus 4.7 introduced the current Claude tokenizer, on which 1M tokens is roughly 555k words, or about 2.5M Unicode characters. Your 600,000 words are over that estimate, so plan to trim or split the text for Claude Opus 5.

The confusion usually comes from the older ratio: models before Claude Opus 4.7 fit about 750k words in 1M tokens, a figure that would have left room for your text. If counting words is awkward, compare your character count with 2.5M instead. All of these numbers are approximations, so leave yourself margin.